Unlimited liability, IP assignment and any item on a playbook's "never accept" lists typically have to be escalated whatever the contract is worth. A low contract value does not exempt such a term from going to an approver. Items of this kind are called automatic escalation triggers in escalation-flagger, the approval-routing skill of the commercial-legal plugin in Anthropic's claude-for-legal repository.